A florist who runs two shops has just linked her order system to Claude and wants to know whether the link really sees her orders or only looks as if it does. The build-connector skill in Anthropic's Small Business plugin answers this in its Zapier reference, `use-zapier.md`, with a test against the owner's actual use case.

Claude is told to begin by calling `inspect_zapier_actions` with the `tool_name` of the chosen read action, which returns its exact parameter schema. Next comes `execute_zapier_read_action`, after which Claude shows the florist the real data it pulled and asks if it is correct. The reference calls this the only way to confirm that the connection reads her actual data and that nothing was quietly left unmapped. If the florist spots a missing delivery date, she has found a gap that a successful call alone would have hidden.